An organization looking for SOC 2, ISO 27001 and ISO 42001 certifications, default privacy for staff conversations and no model training on its data by default will find all three on either of two Claude plans. Default data handling doesn't separate Team from Enterprise, because it is identical on both. The no-training default has the same exception on each plan: thumbs-up or thumbs-down feedback, which Owners control, sends that conversation to Anthropic, where it may be used to improve Claude.